**Q: I run a procurement team and I'm curious where we rank. Besides research, what were organizations planning to build agents for, according to the 2026 State of AI Agents Report?**

Procurement came last of the seven categories. In the 2026 State of AI Agents Report on claude.com, research and reporting led plans for the next 12 months at 56%. The rest followed in this order:

- Supply chain optimization: 49%
- Product development: 48%
- Financial planning and analysis: 47%
- Regulatory compliance: 41%
- Recruitment: 39%
- Vendor procurement: 31%

Even the lowest category drew close to a third of respondents. The report interpreted this spread as a sign that organizations were starting to treat AI agents as enterprise-wide infrastructure instead of tools belonging to a single department.